**Worked example: one denial, traced from delivery to the Activity Feed**

Suppose an engineer at a Claude Enterprise organization (the only kind that can use Inference hooks) runs an AI security server, the HTTPS service that Anthropic calls for an allow or deny verdict on each governed request. The server keeps a table of its own design:

```sql
CREATE TABLE verdicts (
  webhook_id   TEXT PRIMARY KEY,
  verdict      TEXT NOT NULL,
  reference_id TEXT
);
```

1. **A signed `POST` arrives.** The server reads the `webhook-id` header. No other delivery shares this value, and the body carries the same value as `request_id`.
2. **The server looks the value up.** Anthropic retries exactly once, after 100ms, and only if the connection attempt failed. That retry repeats the original `webhook-id`, so the header serves as an idempotency key: a row that already exists means this delivery was already handled.
3. **The scan ends in a deny.** The server inserts a row with `webhook_id` as the primary key and saves the `reference_id` that it returns with the verdict.
4. **Anthropic logs the denial.** An `inference_hooks_request_denied` compliance activity appears in the Activity Feed, holding the `reference_id` from step 3.
5. **A teammate investigates later.** They copy the `reference_id` from the activity and query the table:

```sql
SELECT webhook_id, verdict FROM verdicts WHERE reference_id = ?;
```

The two columns do separate jobs. `webhook_id` comes from Anthropic and keeps the table at one row per delivery. `reference_id` is what the server sent back, and it links the Activity Feed entry to the row. Had step 3 left it out, the query in step 5 would have nothing to match.